The `insert` command of the Claude API memory tool adds text at a chosen position in a file. Its fields are `path`, `insert_line` and `insert_text`.

```json
{
  "command": "insert",
  "path": "/memories/todo.txt",
  "insert_line": 2,
  "insert_text": "- Review memory tool documentation\n"
}
```

The text goes after line `insert_line`, so this request places it following line 2. A value of `0` means the beginning of the file. Your client-side handler's recommended success string is `"The file {path} has been edited."`